A game studio moves its Go dialogue-generation service onto a service account key for the Claude API. The key was scoped to the whole organization, and the developer wonders how a request says which workspace it is meant for.

The answer is an HTTP request header named `anthropic-workspace-id`. Its value is the ID of the workspace. Setting it is needed when the API key is either a personal key or a service account key and its scope is the organization, which matches the studio's setup.

The Anthropic Go SDK offers a per-request option for choosing the workspace, so the choice can be made on each call. The studio's service therefore keeps its organization-scoped key and makes sure every request it sends to Claude carries the workspace ID in `anthropic-workspace-id`.